For security, Zoom apps upgrading from v2.x to v3.x should generate the join signature on their server. The v3.x `client.join()` call receives that signature alongside the SDK key and meeting number:

```javascript
client.join({
  sdkKey: key,
  signature: serverGeneratedSignature,
  meetingNumber: number
});
```

The field it replaces is `sdkSecret`, which v2.x code passed to `client.join()` and which v3.x no longer has. The SDK Upgrade Guide in the partner-built Zoom plugin for Claude, in the anthropics/knowledge-work-plugins repository, gives this as its example of an API signature change between versions.